To debug a rule that flags database migrations in pull requests, a developer at a bike-sharing startup searches the company's screening logs for the rule's prompt. She hopes to see what the model was given. The search returns nothing.

The rule is a custom classifier that her repository defines for Claude Approvals (beta), which makes model calls to evaluate GitHub pull requests, including classifier runs. The logs come from the AI security server her Claude Enterprise organization uses with Inference hooks, the feature that collects an allow or deny verdict on governed requests.

Approvals calls aren't governed requests. The pull request content, the classifier prompts and the tool calls in them aren't sent to the endpoint, so the server can neither log nor deny them. Her organization sees the results of these calls but not their transcripts.